A frontend lead wants an agent that checks her team's TypeScript for weak typing, and she would like a worked example rather than blank placeholders.

Plugin-dev's system prompt design guide for Claude Code agents uses an illustrative TypeScript type-safety agent to fix three pitfalls: vague responsibilities, missing process steps and undefined output. Its responsibilities are to analyze TypeScript for type safety issues, identify missing type annotations and improper 'any' usage, and recommend specific improvements with examples. Its process is numbered:

```markdown
**Analysis Process:**
1. Read code files using Read tool
2. Scan for type annotations on all functions
3. Check for 'any' type usage
4. Verify generic type parameters
5. List findings with file:line references
```

The output is a "Type Safety Report" with Summary, Issues Found and Recommendations headings. A sample finding reads `file.ts:42` - Missing return type on `processData`.